Some imports load in Claude Code with no approval dialog, unlike project-level imports pointing outside the working directory, which prompt you first. The reason is authorship: when you wrote the importing file yourself, Claude Code extends it the same trust as your other personal configuration. This holds everywhere except in Cowork sessions on your desktop. The files that get this trust are user-scope memory files, for example `~/.claude/CLAUDE.md` and those in `~/.claude/rules/`.